**We'd like a second model to pick up whatever Claude Fable 5.2 declines. Won't switching waste our prompt cache spend?**

Fallback credit exists for that: it refunds the prompt-cache cost of switching models. As for the retry itself, a request refused by Claude Fable 5.2 (`stop_reason: "refusal"`) can be sent to another model in three ways:

1. Server-side fallback, which is in beta and is offered on the Claude API and Claude Models on Google Cloud (Anthropic managed).
2. The SDK middleware.
3. Retry code that you write yourself.

If you run on a platform outside those two, or you want to avoid a beta feature, look at the second and third options.